**People keep mentioning an "orchestrator" with Claude. What is it, and what do I configure to get one?**

The orchestrator strategy is a multimodel design in which a frontier Claude model runs the loop and fans subtasks out to lower-cost worker models. The frontier model plans, dispatches the work and synthesizes the results, while the workers handle the bulk.

You build it with multiagent orchestration in Claude Managed Agents. Configure an orchestrator agent, then configure the subagents it is able to call. Each agent has its own model, so the tiers can differ. One pairing Anthropic measured used Claude Opus 5.5 as the orchestrator with Claude Sonnet 5.5 subagents.